A plant connecting a new system to Claude for Manufacturing ends up with either a working connection or, on the last of seven access tiers, an export specification. Supporting documents come with it. One records which tier was chosen, another maps fields, and a third lists what access was granted, to what, and whether read or write. The user is also shown test results from the customer's real data and receives a note on how the connection fails. The `custom-connector` skill defines this set, with a connection at Tiers 1–6 and the specification at Tier 7.